An eval bill far larger than the number of scored cases suggests can come from a runner that retries rate-limit errors instantly. Under a rate limit, such a loop piles up calls to Claude unseen, and one passing 429 may be enough to tear down the batch. The remedy for 429 and overloaded responses is to limit how many attempts are made, record how many retries each attempt took, and wait between tries using jittered backoff.